The Conquest MCP Server lets a Claude user explore and apply strategies from Strategic Advice Manager® (SAM), Conquest's AI expert system, and several of its tools concern strategies. They include `apply_strategy`, `get_strategy_suggestions`, `get_strategy_annotations`, `set_strategy_enabled` and `update_strategy_settings`. These five names appear among the 21 tools on the server's Claude marketplace listing.